**Prompt review: a call prep request in Claude Cowork**

A rep drafted this request for Claude Cowork the day before a sales meeting:

```
Summarize the Northwind deal from Salesforce.
```

The reviewer suggested replacing it with this version:

```
I'm meeting Northwind tomorrow. From the Salesforce record, the last three Gong transcripts, and the mutual action plan, write the prep sheet: where the deal is, what they care about, the two or three asks I should make on this call, and the likely objections with our response.
```

**Comment 1: ask for actions.** The first draft requests a recap. The phrase "the two or three asks I should make" turns the sheet into a plan, so the rep knows what to land before the call ends.

**Comment 2: attach answers to pushback.** The words "with our response" mean that every likely objection arrives with the line the rep will use, drawn from what has already worked in the transcripts.

**Comment 3: supply history.** Three Gong calls give Claude enough material to notice the topics the buyer keeps returning to. That pattern is the basis for "what they care about."

**Comment 4: go beyond the CRM stage.** The first draft leans on Salesforce alone. Put the mutual action plan, your own notes and the proposal into one folder on your machine, and set it as the working folder in Cowork's chat bar. Claude then reads deal status from the document you actually maintain, not just the CRM stage field. The working folder is also where Claude writes the finished sheet.